Jonas, a backend developer, has a thread where Claude seems stuck and keeps building on an assumption the team dropped. His workaround so far has been to abandon the thread.

Claude Tag offers a restart command for a session (the running conversation behind a thread or channel) that is stuck or carrying context the next reply shouldn't build on:

```text
@Claude !restart
```

Claude archives the current session, starts a fresh one in its place, and confirms once the replacement is ready. If the restart can't complete, Claude says so, and Jonas can run `!restart` again. The command must be sent without extra words.

Restarting requires the same access as messaging the session directly. A project manager who can only observe the thread can't restart it and has to leave that to someone like Jonas.